**The backend and the gates in the commerce-agents architecture**

The backend in the anthropics/commerce-agents reference architecture, meaning a deployment's implementation of `StorefrontBackend` for a shopping agent or `MerchantBackend` for a merchant agent, enforces four kinds of rule: eligibility, pricing, inventory and quantity. The gates have a different job, which is checking provenance and caps. The commerce-trust-safety skill of the commerce-builder plugin is the reference given for the gates.